A finance controller planning his week asks a colleague what happens, and in what order, when a new subsidiary's crypto accounts are brought into TRES Finance. He wants to know whether cost basis comes before or after the balances are checked.

The `tres-onboarding` skill in the TRES Finance plugin for Claude Code fixes the sequence at 8 steps:

1. Upload wallets
2. Data collection (commit)
3. Validate balances
4. Reconciliation
5. Cost basis
6. Export unidentified addresses
7. Import contacts
8. Rollup rules

So cost basis is step 5, and it runs only after balances have been validated in step 3 and gaps reconciled in step 4. The commit in step 2 pulls on-chain data for the wallets added in step 1. The skill tells Claude to work through the steps in this order.